`items.schedule.cron.upcoming_runs_at`, the list of upcoming cron occurrences in the Anthropic Terraform provider's `anthropic_beta_deployments` data source, does not promise exact start times. According to the provider's documentation, each fire of a deployment's schedule is offset by a small per-schedule jitter, that is, a small offset in timing. As a result, a run will actually start at its listed time or shortly after it.